**Q: I'm a copy editor. Am I right that brand-review gets down to details like Oxford commas and spelling out acronyms?**

You are right. The Style Guide Compliance check in the `brand-review` skill, from Anthropic's Marketing plugin, covers grammar and punctuation according to the style guide, and it gives the Oxford comma and title case versus sentence case as examples. It asks whether acronyms are defined on first use. The check also covers formatting conventions for headers, lists and emphasis, along with number formatting and date formatting. It is one of the four dimensions the skill evaluates when brand guidelines are configured, so these details are judged against your style guide.